**Q: How much browser fingerprint detail ends up in Claude for M365 usage events? Full user agent?**

Not in these events. In Outlook, most usage events name which Outlook app is in use. The browser's family, such as Edge, and its major version appear on events sent when one of the add-in's databases is created, opens slowly, opens without its tables, or refuses to open, or when a page stops using one until it reloads. The event for a failed operation on saved chat history, such as a read, save, or delete, gives the browser family. Nothing else from the user agent is kept in these events.

Error reports are separate: those sent to Sentry with a Claude account sign-in carry the whole user agent string.